Chats located in a different project, or in no project at all, can be affected when a Claude Enterprise organization removes a project in claude.ai's new projects experience. Two groups are exposed: those opened from a Cowork session, and those belonging to a classic (chat-bundling) project that was upgraded. No list of them appears in the response from the Compliance API's Delete project endpoint.